**What an outsider sees at a public link**

Someone outside your organization who follows a public link to your live dashboard gets the page but none of its live sections. So does anyone who opens that link while signed out of claude.ai. In both cases the page's MCP connector calls don't run. Public sharing itself is possible for connector-backed Claude Code artifacts, as is sharing inside the organization, subject to your plan and organization settings. Artifacts are web pages published from a session, and they gain connector calls in Claude Code v2.1.209 on Pro, Max, Ultra, Team, and Enterprise plans.